**Q: We point Claude Code at a custom endpoint with `ANTHROPIC_BASE_URL`. I figured our organization's Claude in Chrome policy doesn't apply in that setup. Am I wrong?**

On current versions, yes, the policy applies. Claude Code 2.1.359 (January 5, 2027) changed Claude in Chrome to follow your organization's Claude in Chrome policy when `ANTHROPIC_BASE_URL` is set. Setting that environment variable does not exempt a session from the policy.

If Claude in Chrome behaved differently after an update on a machine where `ANTHROPIC_BASE_URL` is set, compare what you see with your organization's Claude in Chrome policy. Running `claude --version` shows whether the machine is on 2.1.359 or later.